**Does the Managed Agents Helm chart inspect the requests a sandbox makes to `api.anthropic.com`, or just the destination?**

Just the destination. The `cma-sandboxes` chart for Claude Managed Agents (beta) limits which hosts a sandbox can reach, and it places no limit on what the sandbox sends to them.

That makes access to `api.anthropic.com` a way for data to leave a self-hosted sandbox. Code running there can call the Claude API with a Developer API key of its own, then use features that contact other servers, such as the MCP connector. The chart doesn't prevent this. Preventing it takes a proxy outside each sandbox that forwards only that session's API calls, with every other route to the API blocked.